`rbac_group_id` identifies the group in responses about RBAC (role-based access control) group members for Claude Enterprise organizations on Anthropic API version `2026-10-21`. It shows up when members are listed, added or removed. The earlier field, `group_id`, is absent from all three responses, and the API gives no error to flag that. Since newer SDK and `ant` CLI releases default to this version, membership code running on them should read `rbac_group_id`.